Three requests for AI help land on an IT manager's desk in one week: process product returns, onboard new employees, and troubleshoot a baffling system fault. He suspects they need different designs.

Anthropic's "Building Effective AI Agents" guide sorts problems by complexity into three groups. Single-domain problems, such as answering product questions, processing returns and generating reports, go to single agents, which handle straightforward, repeatable tasks efficiently. Multi-domain but predictable problems, such as employee onboarding, compliance workflows and standard analysis tasks, go to sequential or parallel workflows, because the steps can be mapped out though each stage needs different expertise. Complex, open-ended problems, such as strategic analysis, research projects and system troubleshooting, go to multi-agent architectures, since they must be broken into smaller parts and tackled with different approaches.

By that sorting, returns get one agent, onboarding a workflow, and troubleshooting several agents.